**Counting a member's tagged requests**

A Claude Enterprise organization can see how many of a member's requests to Claude models ran under a tag, in any product. The project's tag decides for requests inside a project; elsewhere, the tag on the chat or session decides. Numbers for a recent day may rise later. Null comes back for grouped rows, ranges longer than 31 days, `project_id` or `rbac_group_id` filters, organizations without tags available, and unreadable counts. The field is `claude_apps_tagged_request_count`, part of each row from the Claude API's beta List User Activity endpoint (`GET /v1/organizations/analytics/users`), which requires `read:analytics`.